Reviewing a junior colleague's pull request, tech lead Marcus sees a single settings file committed to the website's front-end repository. It holds every value for their Zoom Contact Center project, and the junior asks why that is a problem when the feature needs several kinds of keys.

The contact-center skill in the Zoom plugin, part of Anthropic's knowledge-work-plugins repository, speaks to both points. It notes that Contact Center implementations often mix OAuth credentials with flow/campaign keys, so it is common for one project to use a value like `ZOOM_CLIENT_SECRET` together with one like `ZCC_CAMPAIGN_API_KEY`. It then warns: "Keep OAuth secrets and campaign keys out of client-side source control." The warning covers both groups, and the front-end repository is client-side source control. Marcus asks his colleague to take the OAuth secret and the campaign key out of that repository before merging.